Between appointments, a salon owner has two minutes to ask for "sales by location vs last year." She dreads a long back-and-forth in which each answer triggers another question.

Claude, when following the report-builder skill in Anthropic's Small Business plugin, is told to infer what it reasonably can from the owner's description. Her phrase already gives the metric (sales), the grouping (location) and the comparison (last year), so Claude does not ask about those. It asks only about what is genuinely ambiguous, such as which window of time each run should cover. Whatever questions remain go out in one batch rather than one at a time, so the salon owner can settle them all in a single reply and get back to her clients.